**Q: If my Python app streams Claude's replies through the tool runner, I lose the complete message object and have to stitch the pieces together myself, right?**

No stitching is needed. In the Python SDK's beta tool runner, which runs your tools automatically when Claude calls them, you enable streaming by passing `stream=True` to `client.beta.messages.tool_runner(...)`. The runner then yields `BetaMessageStream` objects, one for each turn. You can iterate a stream for its events, and calling `get_final_message()` on it returns the accumulated message for that turn.

```python
for message_stream in runner:
    for event in message_stream:
        print("event:", event)
    print("message:", message_stream.get_final_message())
```

Because the method belongs to the stream and not to `runner`, a run with several turns gives you one accumulated message per turn.